The reach of fallback credit ends at the retry's cache cost. This Claude Platform beta lets a refused request be retried on another model with its cached tokens billed at the cache read price. It does not refund the refusal, and it does not refund server tools that ran before the refusal. Which refusals are billed in the first place is a separate matter, settled by Anthropic's Refusals and fallback pricing documentation.